**What do "Activity" and "You" on a Claude plugin's page mean? I figured both were monthly numbers.**

Only one of them covers 30 days. These usage figures appear on a plugin's page on Team and Enterprise plans:

* **Activity** is the number of runs in the last 30 days.
* **You** is the number of runs by you in the last 90 days. It appears when you open the plugin from your own list of plugins.

For a finer breakdown, check whether the page has a **Skills** tab. Where it does, that tab shows runs in the last 30 days for each skill, the individual sets of instructions that the plugin gives Claude.